Following the active speaker and showing a shared screen are manual work for an app that renders raw Zoom video itself on Windows; the share must be drawn from raw data. When the Zoom Meeting SDK does the rendering instead, both are built in. According to the comparison in the Meeting SDK (Windows) skill of the partner-built Zoom plugin, the SDK-rendered approach tracks the speaker through `VideoRenderElement_ACTIVE` and displays screen sharing through `ICustomizedShareRender`.